One visible `option.WithAPIKey` call may not be the only credential a Go client for the Claude API is judged to have received. In SDK v2, which uses API version `2026-10-21`, forwarding the default options to `anthropic.NewClient` turns whatever credential they found in the environment into a passed one, and two passed credentials make all requests fail. Nothing is lost by removing them, because `NewClient` already applies the function that produces them, `anthropic.DefaultClientOptions()`.